A customer-managed key, whether the company's own or a customer's, is optional when offering Enterprise Frontier Safeguards (EFS) on Claude Platform. Access to keys can take a day longer than EFS access. To use one, select **Organization** on the Claude Console's Data retention page and wait for **Encryption keys** to show up before registering the key or creating the workspace. If it's still missing after a day, ask the account team or contact support.